**Is there a screen that lists the sessions risk detection didn't review? I've clicked around our self-hosted Managed Agents console and only see numbers.**

The risk detection page gives only a count, in a form such as **Last checked 6 of 9 sessions**. The names of the missed sessions are in the server log. Search it for these four strings, whose lines name the sessions:

- `call failed`
- `no usable reply`
- `session not reviewed`
- `session left out`

To get the log of a self-hosted Claude Managed Agents server, run the command for your deployment:

```bash
# Docker Compose
docker compose logs migrate cma-server

# Kubernetes
kubectl -n cma-server logs -l anthropic.com/role=server --tail=-1 --prefix
```

Search the log before you restart the server.